A logistics company extracts shipment details from freight emails in bulk and loads them into a database. The requests go to Claude through the Message Batches API with structured outputs, which supply a schema for the response. The loader trusts anything marked successful, and once in a long while a row fails to parse.

A `succeeded` result type says the request completed and includes a message. With structured outputs, that message can in rare cases still fail to match your schema. The loader should therefore check the stop reason before using the result. The stop reason is the `stop_reason` field on the result's message, which appears in the results file as, for example, `"stop_reason":"end_turn"`.

On models later than Claude 5.5, a stop reason can tell you when the output didn't match the schema. Adding this check ahead of the database insert lets the loader set such emails aside.